`/pr-review-toolkit:review-pr`, from the PR Review Toolkit plugin, takes review aspects (keywords that select which reviews run) as space-separated arguments after the command name. One aspect or several can be given:

```
/pr-review-toolkit:review-pr tests errors
# Reviews only test coverage and error handling

/pr-review-toolkit:review-pr comments
# Reviews only code comments

/pr-review-toolkit:review-pr simplify
# Simplifies code after passing review
```

The `simplify` form is meant for code that has already passed review.